# How to connect an MCP server to Claude Tag with a sign-in

With the **Sign in** option, an admin signs in to a remote MCP server one time and Claude acts as that account afterward. Before starting, have ready an account made for Claude, such as a service account. It needs access to the MCP server and doesn't need access to Claude.

1. Open **Organization settings > Claude Tag**. Under **Claude's access**, select the **Claude's connectors** tab and click **Add**.
2. Look for the server in the list. A **Custom** badge means that your organization has already added this server on claude.ai, so select it and skip to step 5.
3. If the server isn't listed, select **Custom connector** and set **Credential type** to **MCP Connector**. Choose the server if the picker shows it.
4. If the picker doesn't show it, select **Add custom connector…**, enter the server's URL, and click **Verify connector**. This action also adds the server to your organization's **Connectors** page. Should a **Register anyway** button appear, check the URL before clicking it. An admin who has no **Add custom connector…** option must ask an Owner to add the server for the organization.
5. On the **Sign in** tab, click the sign-in button and sign in with the account made for Claude. Complete the sign-in in the browser where you began it.

After the connection is made, the server's tools are available to Claude in new threads wherever the connector applies. A new thread picks up the connector without any further action, so start one when you first try the tools.